**New here. How do I set up Claude Duet?**

Setup has two steps. First, get access to Claude Duet, Anthropic's proactive agent for work: either download the app, which is offered for iOS, Android, and Mac, or open claude.ai/duet on the web. Second, connect the tools you use for work, such as your email and calendar. After that, Anthropic suggests picking one thing on your plate and asking Claude to take it on.

As of the December 10, 2026 announcement, Claude Duet was available to Pro, Max, Ultra, and Team subscribers, except in the EEA, the UK, and Switzerland, where Anthropic said it was working to add support.